# Decision guide: static matcher or CEL condition in a Workload Identity Federation rule

In Workload Identity Federation (WIF), a federation rule's `match` block selects which JWTs from your identity provider can be exchanged for an Anthropic access token. The static matchers are `subject_prefix`, `audience` and `claims`. The `condition` matcher takes a Common Expression Language (CEL) expression. For constraints on the subject and other claims, choose by what you need to test.

| You need to accept | Use |
| --- | --- |
| One specific subject | `subject_prefix` with the full `sub` value and no `*` |
| Subjects that share a beginning | `subject_prefix` ending in `*` |
| A top-level claim equal to one string | `claims` |
| A nested, numeric, boolean, list or map claim | `condition` |

Without the trailing asterisk, `subject_prefix` is an exact comparison, so `repo:acme-corp/` matches only a `sub` that is literally that text. The value `repo:acme-corp/*` matches every `sub` that starts with `repo:acme-corp/`. The matcher is case-sensitive.

The `claims` map pairs each top-level claim name with one required string:

```json
{
  "subject_prefix": "repo:acme-corp/*",
  "claims": { "ref": "refs/heads/main" }
}
```

Accepting either of two branches is a case for CEL, since a map entry holds a single value. A condition must come out as `true`, and its only variable is `claims`, the full decoded claim set as a map in which nested objects are nested maps:

```text
claims.sub.startsWith("repo:acme-corp/") && claims.ref in ["refs/heads/main", "refs/heads/release"]
```

Reach for CEL only when the static matchers cannot state the constraint. A condition is a security boundary, and an expression that is `true` for more inputs than you planned hands out broader access than you planned.